**Changing the URL that `ant` calls on Anthropic-managed Google Cloud**

Redirecting the `ant` CLI with `--base-url` or `ANTHROPIC_BASE_URL` has no effect on Claude Models on Google Cloud (Anthropic managed). The platform has a separate override, and it carries a consequence: the Google token is sent to the overriding URL. An old setting left in a shell would therefore get that token and should be cleared. On `ant` 1.43.0 or later, the override is the variable `ANTHROPIC_GOOGLE_CLOUD_BASE_URL` or the flag `--google-cloud-base-url`.

```bash
unset ANTHROPIC_GOOGLE_CLOUD_BASE_URL   # remove a leftover override
```